**Q: How do I block people with the wrong role from an Express route in my Zoom integration, and what do they get back?**

The Zoom plugin's authorization-patterns reference (anthropics/knowledge-work-plugins repository) offers a middleware for your own backend called `requireRole(allowedRoles)`. It reads the role from `req.user?.role`, which your app's own auth system supplies. When the role is missing or absent from the allowed list, the caller receives HTTP 403 with a JSON body, and `your_role` is `'none'` if no role was found. Otherwise the middleware calls `next()`.

```javascript
function requireRole(allowedRoles) {
  return (req, res, next) => {
    const userRole = req.user?.role; // From your auth system

    if (!userRole || !allowedRoles.includes(userRole)) {
      return res.status(403).json({
        error: 'forbidden',
        message: 'Insufficient role permissions',
        required_roles: allowedRoles,
        your_role: userRole || 'none'
      });
    }

    next();
  };
}
```